**Q: First time touching Zoom's web SDK. What do I import, and what has to run before anyone can join a meeting?**

The frontend example for Pattern 3 (REST API + Meeting SDK events) in the Zoom plugin from anthropics/knowledge-work-plugins imports `ZoomMtg` from the `@zoom/meetingsdk` package. It first makes two preload calls, `ZoomMtg.preLoadWasm()` and `ZoomMtg.prepareWebSDK()`. It then calls `ZoomMtg.init()` with three options besides the callbacks: `leaveUrl: window.location.origin`, `patchJsMedia: true` and `leaveOnPageUnload: true`.

```javascript
import { ZoomMtg } from '@zoom/meetingsdk';

ZoomMtg.preLoadWasm();
ZoomMtg.prepareWebSDK();

ZoomMtg.init({
  leaveUrl: window.location.origin,
  patchJsMedia: true,
  leaveOnPageUnload: true,
  success: () => {
    // Join meeting
  },
  error: (err) => {
    console.error('Init error:', err);
  }
});
```

The example makes its `ZoomMtg.join()` call where the "Join meeting" comment sits.